A research director asks a project lead for a short document that shows what might derail the study and what the team would do about it. The lead needs a format.

The Adversity Response Planning skill in Anthropic's Bio-Research plugin ends in a three-page Adversity Playbook. Page 1, Anticipated Crises, is a table:

```
| Crisis | Likelihood | Impact | Timeline | Growth Opportunity |
|---|---|---|---|---|
| [Crisis 1] | H/M/L | H/M/L | Early/Mid/Late | [Skill developed] |
```

Page 2, Upgrade Strategies, covers each high-priority crisis with five entries: the crisis, the fix strategy, the upgrade strategy (how to make the project better while fixing it), the alternative path if the fix doesn't work, and the ensemble position (how it fits in the family of possible projects). Page 3, Resilience Rituals, lists recurring habits and a crisis protocol.